A new engineer joins a team building a travel-itinerary agent on Claude Managed Agents. He can create API keys and make calls, but in the Claude Console he can't open a session or download a file. The team's provisioning script lists him as `workspace_restricted_developer`, a name he doesn't recognize.

That value is the Admin API name for the Workspace Limited Developer role, one of the roles a member can hold in a Claude Platform workspace. The role can create and manage API keys and use the API. In the Console, it cannot do the following:

* Open or start sessions, open memory stores, or manage deployments for Claude Managed Agents
* Download or delete files on the Files page

These limits apply only to the Console's interface and not to the API. If he needs those Console actions, the Workspace Developer role is the one without these limits.